An operations manager who trains new hires notices that staff outside engineering open their AI coding tool and do not know how to apply it to spreadsheets or budgets. What could the company hand them to start with? Pendo, a product analytics company whose use of Claude Code extends beyond its engineers, distributes skills. According to Zain Lakhani, Pendo's Chief AI Officer, the company has an in-house package of skills that it gives to employees. He named finance skills and Excel skills as part of it. The package has two origins: some of the skills come from the public library, and some are custom. Lakhani described this in Anthropic's customer Q&A with Pendo, alongside the virtual desktop through which everyone at Pendo can code inside Claude Code.